**Q: Since most async methods in the Anthropic Java SDK give back a `CompletableFuture`, I assumed streaming would too and tried chaining `thenApply` on it. How am I supposed to read the chunks?**

Streaming is one of the cases that works differently. On an asynchronous client, `createStreaming` returns an `AsyncStreamResponse`, imported from `com.anthropic.core.http.AsyncStreamResponse`. You consume it by calling `subscribe()` with the code that should run for every chunk:

```java
client.async().messages().createStreaming(params).subscribe(chunk -> IO.println(chunk));
```

In this line, `client` is the default synchronous `AnthropicClient`, `async()` switches it to asynchronous execution, and `params` is a `MessageCreateParams` for your Claude request. Each `chunk` is a `RawMessageStreamEvent`. If you compile on a JDK earlier than 25, swap `IO.println` for `System.out.println`.